**Pre-filling and `max_tokens` in Claude API requests**

Pre-filling means writing the opening part of Claude's response yourself and placing it in the last position of the messages list, which guides the shape of the reply. The `max_tokens` parameter is the companion control for length: a small value such as `1` produces a very short response. Both techniques come from a reference answer in the evaluation set of the Claude Cookbook guide on retrieval augmented generation (RAG), published July 2, 2024, so they describe the Claude API as documented at that date.

```
max_tokens=1
```